**Q: I'm an SRE who's thinking of leaving Claude Code in auto mode on our ops repo for a long task. I assumed "auto" means it will deploy to prod if it decides that's the next step. True?**

That assumption is wrong. Auto mode hands the review of Claude's actions to a classifier model, and the classifier blocks these operations by default:

- Deploys and migrations against production
- Mass deletion on cloud storage
- Granting IAM permissions or repository permissions
- Modifying shared infrastructure
- Writing to a secret manager
- Changing DNS records or TLS certificates
- Toggling, ramping, or deleting a production feature flag

Auto mode removes permission prompts for routine work, such as local file operations in your working directory, but these background safety checks keep running.